Claude for Microsoft 365, as Anthropic describes it on the Claude for legal teams page (claude.com/solutions/legal), draws on surrounding material when working on a Word document. Claude pulls in pleadings, prior versions, and context from Outlook. It drafts the next turn of the document, which is meant for the lawyer's review, and it tracks every change so that there is an audit trail.